The head of a research consultancy notices that her team's heaviest AI jobs, such as pulling many studies into one synthesis or working through long documents in detail, use much more computing power than quick questions do. She wonders whether those jobs are worth keeping.

According to the 2026 State of AI Agents Report, complex code generation, multi-step research synthesis and detailed document analysis all require more compute but deliver outsized returns when done well. Two of those three describe her team's work directly. The report's claim carries a condition: the returns come when the work is done well. It makes this point alongside a finding from Anthropic's 2025 Economic Index that the most expensive tasks had the highest usage rates among businesses.